On a machine with managed settings or a managed-mcp.json, Claude Code gives the outermost seat to one of its own mods (plugins whose behaviour lives in a hooks module). The same happens for a Team or Enterprise organization, and wherever the HIPAA mod is on, although there the seat is right behind the HIPAA mod. The placement then lasts for the rest of the session, and managed `prependPlugins` can say otherwise. The mod placed this way is `sec-default`, which keeps organization settings and policy out of installed plugins' reach.